Four model families, with Claude Mythos absent, make up one platform's support for adaptive thinking, which lets Claude choose how much to reason on each request. The fourteen models are Claude Fable 5.2, 5.1, and 5; Claude Opus 5.6, 5.5, 5, 4.8, 4.7, and 4.6; Claude Sonnet 5.6, 5.5, 5, and 4.6; and Claude Haiku 5.5. They are available for the Messages API and Managed Agents alike on Claude Platform on AWS.